# Describing a Tool to Claude on Amazon Bedrock

A tool, in the sense used for Claude on Amazon Bedrock, starts as a function in the developer's own code. Once the function exists, the next job is to write a JSON schema for it. The schema tells Claude which arguments the function expects and how to use it properly.

JSON Schema predates AI tools. It has served for years as a standard way to validate data, and tool use borrows it to describe a function's arguments.

A tool definition has two main parts, and each answers a different question. The name and description sit at the top and help Claude understand when the tool should be used. Below them comes the schema proper, which describes the function's arguments in detail.

On Amazon Bedrock both parts are held in a `toolSpec`. The outline below shows its three members for a weather tool, with the contents elided:

```python
{
    "toolSpec": {
        "name": "get_weather",
        "description": "...",
        "inputSchema": {...}
    }
}
```

The keys `name` and `description` make up the first part, the one that concerns when to use the tool. The key `inputSchema` is the second part and holds the detailed argument specifications. For `get_weather`, that specification is a required string called "location". The configuration can look intimidating at first, but it is straightforward once these two parts are told apart.